While debugging odd answers from a coffee-roasting advisor on Claude Fable 5.2, a developer logs the full Claude API response and finds thinking blocks with no text in them.

The blocks are empty because `thinking.display` defaults to `"omitted"` on this model. The same default applies to Claude Fable 5.1 and 5; Claude Mythos 5.2, 5.1, 5 and Mythos Preview; Claude Opus 5.6, 5.5, 5, 4.8 and 4.7; Claude Sonnet 5.6, 5.5 and 5; and Claude Haiku 5.5. These models return no thinking text unless another value is set. To read a summary of the reasoning, the developer sends:

```json
{"thinking": {"type": "adaptive", "display": "summarized"}}
```

No beta header is needed for `"summarized"`, and it doesn't change what Claude generates or what is billed. When Claude skips thinking, there is no block at all.